Two steps put a Claude Managed Agents (beta) agent into fast mode. First, pick a model that supports fast mode on Claude Managed Agents, such as `claude-opus-5-5`. Second, pass `model` as an object and give its `speed` key the value `"fast"`. Expect premium pricing once the mode is on. With the Python SDK, an agent can be created that way in one request:

```python
agent = client.beta.agents.create(
    name="Coding Assistant",
    model={"id": "claude-opus-5-5", "speed": "fast"},
    system="You are a helpful coding agent.",
)
```